# Worked example: growing a GitHub assistant from one tenant to many

A small team builds a repository assistant on Claude Managed Agents using the Anthropic Python SDK. The first version serves only the team, so a single GitHub token is hard-coded at session creation time. For one tenant, that works.

Then customers sign up. The shared token stops being workable, since every customer needs a GitHub credential of their own, kept apart from the others. The team adopts vaults, the per-user credential containers in Managed Agents, and creates one for each customer.

GitHub is the first integration. The agent reaches it through the GitHub Copilot MCP (Model Context Protocol) server, for which the simplest credential is a static bearer token: the customer's GitHub personal access token (PAT). With `vault` as that customer's vault and `GH_TOKEN` holding the PAT, the team attaches it through the `client.beta` namespace:

```python
credential = client.beta.vaults.credentials.create(
    vault_id=vault.id,
    display_name="GitHub Copilot",
    auth={
        "type": "static_bearer",
        "mcp_server_url": "https://api.githubcopilot.com/mcp/",
        "token": GH_TOKEN,
    },
)
print(f"credential: {credential.id}")
```

Customers soon ask for Slack, Notion and Asana as well. These fit the same approach, because the vast majority of public SaaS APIs, with Linear, Stripe and Salesforce among them, already have an MCP server or can be wrapped in one in an afternoon.

One question remains: what if a new service will not accept a static token? The credentials API also supports a full OAuth flow with refresh for services that require it. The OAuth shape is passed through the same `auth=` parameter that carried the `static_bearer` dict above, so the team keeps one vault per customer for either kind of credential.